Before committing a validation script that Claude Code will run automatically for her whole team, a DevOps engineer wants a short list of things to check in it.

Her script is a hook, and hooks execute arbitrary shell commands with the user's permissions. The claude.com article "Claude Code power user customization: How to configure hooks" (December 11, 2025) advises considering the risks before running commands and recommends four practices:

- Validate and sanitize inputs from stdin, where hooks receive their JSON.
- Quote shell variables to prevent injection.
- Use absolute paths for scripts.
- Avoid processing sensitive files such as `.env` or credentials.

The article's formatter example shows a quoted variable in a hook's command:

```json
"command": "prettier --write \"$CLAUDE_TOOL_INPUT_FILE_PATH\""
```